**I'm new to Claude Tag. My script tried to edit one of our Bundles and failed with something about an attachment not being supported. What's going on, and where can I make the change?**

You hit `bundle_attachment_not_supported`, an HTTP 400 error in the beta Claude Tag organization API. It means the Bundle has an attachment that this API does not support editing. Because of that attachment, the Bundle can be changed only in claude.ai, so make your edit there instead of through the script. The details object is `BetaBundleAttachmentNotSupportedErrorDetails`, and its one field repeats the code:

```json
{"error_code": "bundle_attachment_not_supported"}
```